**Q: I administer our company's Claude organization. Where is the switch that lets everyone use skills?**

On Team and Enterprise plans, open Organization settings > Plugins & skills and click the "Policy" tab. Two settings there both need to be enabled: Cloud code execution and file creation, and Skills. Skills are the feature that gives Claude specialized knowledge and workflows, and they depend on code execution, so one setting alone isn't enough.

What you find depends on the plan. Team plans have the feature enabled by default at the organization level. On Enterprise plans, an owner must check that both settings are on. Organizations with HIPAA readiness or other regulated configurations start with skills off by default, and an admin can enable them.